Students in a math tutoring chat, built on Claude through Amazon Bedrock, upload one or two homework photos per turn plus an occasional PDF worksheet. Late in long sessions, requests start failing with an `invalid_request_error` about "many-image requests", though no single message is large.

The threshold of 20 images, above which a stricter per-image dimension limit applies, is counted over the whole request. Every `image` block counts, including photos from earlier turns that are resent as history. So do images nested in `tool_result` content, such as screenshots returned to the computer use tool. On Amazon Bedrock and on Claude Models on Google Cloud (Google managed), document blocks such as PDFs add to the total as well.

Eighteen photos and three worksheets make 21 on Bedrock. The developer can keep image and document blocks to 20 or fewer, or resize photos so neither dimension exceeds 3,000 px.